**Processing PHI through Claude: which plan supports it**

An organization that wants to run protected health information (PHI) through Claude needs a Business Associate Agreement (BAA) and a product built to support its HIPAA compliance requirements. Free, Pro, Max, Ultra, and Team plans have no way to turn HIPAA on. The option exists only on Enterprise plans, and both the self-serve and the sales-assisted kind qualify. Anthropic's product for this purpose, which combines the BAA with supporting functionality and safeguards, is the HIPAA-ready Enterprise offering.